**Before sweeping tau2-bench with the `eval-audit-and-sweep` skill, I assume I have to tell Claude Code where thinking and effort get wired into the harness and pick the tasks myself. Correct?**

No, the skill comes with that knowledge. In Anthropic's "Picking the Right Model" workshop, Phase 2 of `eval-audit-and-sweep` (the sweep across models and inference parameters) reads a companion file written specifically for tau2-bench, Sierra's open-source benchmark for agentic tool use. From that file, the skill learns three things: where to patch the harness for thinking and effort, which 20 stratified airline tasks to use, and how to read the results. The workshop's README lists `references/tau2-bench.md` in the skill folder as the sweep specifics for tau2-bench.